An animal shelter's volunteer developer wants a tool-using assistant that matches foster homes to incoming dogs. The shelter's treasurer already pays one AWS bill and has asked that the new assistant show up there.

Claude Managed Agents on Amazon Bedrock suits that request. It is available in beta, and AWS both operates it and bills for it. Requests go to Amazon Bedrock, signed with the shelter's AWS credentials.

One caution applies before she starts copying examples. The other Claude Managed Agents guides describe the Claude API, and Amazon Bedrock departs from them in places. For instance, Amazon Bedrock has no environments API, no Files API and no Skills API for Claude Managed Agents, and a new agent needs an inference profile ID and an IAM role. She should check what differs on Amazon Bedrock first and then follow a general guide with those differences in hand.